"A list can be empty, but how can it be missing?" asks a developer writing an adoption report for a hotel group. Her first call names no record at all, yet it returns a 404:

```text
GET /v1/compliance/activities
```

In the Claude Compliance API, a request that carries no accepted credential receives status 404, type `not_found_error` and the bare message `Not found`. That response is identical to the one for a path that does not exist, and no resource ID influences it, so list endpoints such as the Activity Feed above return it too.

Nothing in the status, type or message separates a missing key from a mistyped URL, so she has to check both. Only `GET /v1/compliance/organizations/{organization_id}/settings` and `GET /v1/compliance/organizations/{organization_id}/security_posture` answer such unauthenticated requests with 401 `authentication_error` instead.